# The KPI card in the build-dashboard skill

The `/build-dashboard` skill, part of the data plugin in Anthropic's knowledge-work-plugins GitHub repository, builds interactive dashboards as single HTML files. A KPI card is a small panel at the top of such a dashboard that shows one headline number and how it changed. The skill's card has three parts inside a `div.kpi-card`: a label, a value and a change line.

```html
<div class="kpi-card">
    <div class="kpi-label">Total Revenue</div>
    <div class="kpi-value" id="kpi-revenue">$0</div>
    <div class="kpi-change positive" id="kpi-revenue-change">+0%</div>
</div>
```

The change element's id is the value's id with `-change` appended, so one id locates both elements.

The JavaScript function `renderKPI(elementId, value, previousValue, format = 'number')` fills the card. It first sets the value's text to `formatValue(value, format)`. That helper knows three formats, `'currency'`, `'percent'` and `'number'`, and returns `value.toString()` for any other. The `'percent'` format prints one decimal followed by a `%` sign.

Next comes the comparison with the prior period, which runs only when `previousValue` exists and is not zero:

```javascript
if (previousValue && previousValue !== 0) {
    const pctChange = ((value - previousValue) / previousValue) * 100;
    const sign = pctChange >= 0 ? '+' : '';
    changeEl.textContent = `${sign}${pctChange.toFixed(1)}% vs prior period`;
    changeEl.className = `kpi-change ${pctChange >= 0 ? 'positive' : 'negative'}`;
}
```

Here `changeEl` is the change element. Its text carries one decimal place and ends in "% vs prior period". A change of zero or more gets a `+` sign and the class `kpi-change positive`, and a decline gets `kpi-change negative`.